**Starting a new conversation to restore sandbox network access**

A new conversation is the fix when Claude says, in an existing Chat conversation in Claude Desktop on third-party (3P), that the advanced file analysis sandbox has no network access. That sandbox is the isolated VM where Claude runs code on attachments. The fix applies after the device has updated to Claude Desktop 2.42304.0 or later, the versions that support sandbox network access. The admin asks the user to open a fresh conversation, where commands can reach the hosts in `allowedEgressHosts`.